The Claude Agent SDK is what Outtake used to take its Recon Agent, an autonomous cyber investigator, into production after prototyping in Claude Code. Jack Hayford, engineering lead for Outtake's agent platform, explained: "We really liked the patterns that Claude Code had introduced, but we needed additional access to the lower level primitives, which we weren't trying to build ourselves." Anthropic's July 2026 article says that carrying over skills and patterns from Claude Code kept the team's velocity. The team gained tighter control over memory, context, and file system without rebuilding the agent loop or session handling.